Zencoder, a provider of AI agents for software engineering, achieved a 2x reduction in AI code churn with Claude, according to Anthropic's customer case study about the company. The baseline for that figure was Zencoder's own previous best solution. The case study attributes the reduction to more accurate code that requires less rework, and lists it among the results of Zencoder's use of the Claude Agent SDK.